Adaptive thinking, set with `"type": "adaptive"` in the `thinking` parameter of the Claude Messages API, lets Claude determine whether to think. A streamed response under this mode may therefore have no thinking block at all. When thinking does happen, its block streams ahead of the text: in one `claude-opus-5-6` response, the `thinking` block sits at index 0 and the `text` block at index 1.